A QA lead named Rosa is listing the failure cases that her team must simulate before shipping a tool that looks up skill revisions. She has covered the happy path and wants to know which failures have their own names.

The tool calls the Claude API's Get Skill Version endpoint, `GET /v1/skills/{skill_id}/versions/{version}`. That endpoint can return two specific error codes, `claude_code_key_creator_not_member` and `organization_on_hold`. Both arrive with HTTP status 400, so the status alone does not tell them apart; the code appears in `error.details.error_code` in the response body. The endpoint can also return the general HTTP errors that any method can return. Rosa's test plan therefore needs one case for each named code, plus cases for the general HTTP errors.